**If I delete our compliance keys, is the Compliance API off?**

*We're retiring an integration, so I deleted its Compliance Access Key in claude.ai. I assume that's how the Compliance API gets deactivated?*

Deleting a key and turning off the Compliance API are separate actions. The deleted key stops working on its next request, with no grace period. The control that disables the Compliance API is the **Compliance API** toggle, the same one used when it was set up.

Decide whether you want it off before touching that toggle. Any activity and transcripts that go uncaptured during the off period can't be recovered afterward, even once you turn it on again. A Claude Console organization with Enterprise Frontier Safeguards can't switch it off itself.